While setting up a Workspace for a new client, a consultant at a design agency sends an update and receives HTTP 400. Reading the response body, he finds `storage_profile_mismatch` under `error.details.error_code`, the field that names the specific failure.

The Claude API's Update Workspace endpoint (`POST /v1/organizations/workspaces/{workspace_id}`) returns this code when the Workspace's storage and its user profile don't match. Only two arrangements are valid: the Workspace and its storage have the same user profile, or neither has one. Different profiles on the two sides break the rule, and so does a profile on just one side.

He should compare the two before sending a `user_profile_id` again. That check deserves care, since a user profile, once set on a Workspace, can't be replaced or removed.